**"Use visual debugging strategically"**

"Use visual debugging strategically" is a recommendation for Claude Code users in Anthropic's agentic coding guide. For UI issues, it means taking screenshots and describing exactly what is wrong. The guide contrasts "the login button extends 20px beyond the container border on mobile screens" with the vaguer "the button looks weird." For command-line tools, the advice is to share terminal outputs from before and after.